`storage` stays set to `inactive` for a customer whom the platform marked while it had only the zero data retention (ZDR) terms, and that customer's status can remain `pending`. In Enterprise Frontier Safeguards (EFS) on Claude Platform, `storage` is an example of a feature that a customer's approval covers. Whenever such a feature stays `inactive`, the platform checks which terms it held when it made the mark.